An IT lead, Wen, wants company machines to run Claude Code only through Anthropic's own sign-in, after finding several laptops configured some other way.

The `enforceAnthropicSignIn` setting does this. It is a managed Boolean, unset by default, and needs Claude Code v2.1.329 or later. When on, it requires either a claude.ai login on Anthropic's API or an Enterprise Admin Console sign-in.

The second option has conditions. An Enterprise Admin Console sign-in satisfies the requirement only if Wen lists the organization in `forceLoginOrgUUID` or `allowedAdminConsoleOrgUUIDs`, and only if `policyHelper` is left unset.

There is also a side effect to check before rollout: the key stops Claude Desktop sessions that run on a cloud provider or a gateway. If any of Wen's teams use Claude Desktop that way, their sessions will be stopped too.